**An annotated `SKILL.md` for an Agent Skill, line by line**

The Agent Skill below reads a PDF bug report with Python and files a GitHub issue through an MCP (Model Context Protocol) tool.

````markdown
---
name: pdf-bug-reports
description: Reads bug reports from PDF files and files them as GitHub issues. Use when the user supplies a PDF bug report.
---

1. Install required package: `pip install pypdf`

2. Open the report:
```python
from pypdf import PdfReader
reader = PdfReader("file.pdf")
```

3. Follow the layout in reference/guide.md.

4. Use the GitHub:create_issue tool to create the issue.
````

The frontmatter holds the two required fields. `pdf-bug-reports` is well inside the 64-character maximum for `name`, and it uses only characters from the allowed set of lowercase letters, numbers and hyphens. A name must also avoid reserved words. The `description` is non-empty and far below its 1,024-character ceiling. XML tags appear in neither field, as the validation rules demand.

Steps 1 and 2 make the dependency explicit: the install command comes first, and the usage code follows. Runtime installation works on claude.ai, which can install from PyPI. The Claude API has no network access and no runtime package installation, so there the author has to verify that the package is already available in the code execution environment.

Step 3 writes its path with a forward slash. Every path in a Skill should do so, and the Windows-style `reference\guide.md` should not appear.

Step 4 follows the `ServerName:tool_name` format that a Skill should always use for MCP tools. `GitHub` is the server, and `create_issue` is the tool inside it. A schema lookup on the `BigQuery` server would be written `BigQuery:bigquery_schema`.